**Design note: bucket and key outages under Enterprise Frontier Safeguards on Google Cloud**

This note covers failure planning for a platform that serves end customers through Claude Models on Google Cloud (Google managed) with Enterprise Frontier Safeguards (EFS, beta). EFS stores retained prompts and responses in our Cloud Storage bucket, and we chose the optional step of registering our own encryption key.

**Scope of an outage.** Storage is shared per region. All end customers in the project rely on one bucket and one key for each region, so losing either reaches every customer who uses it and stops there.

**Bucket loss.** Requests aren't refused at once. A grace period of up to 24 hours applies, and after it the affected customers' requests to the models that EFS covers are refused. A second clock governs data: any record that can't be written within 72 hours is lost. The required response is to restore access and tell the Anthropic account team immediately.

**Key loss.** This failure is faster and wider. Refusals can begin within about an hour, they can hit requests to any Claude model and not only EFS-covered ones, and they can last until the key works again.

| | Bucket unavailable | Key unavailable |
| --- | --- | --- |
| Time to refusals | After up to 24 hours | Within about an hour |
| Models affected | EFS-covered models | Any Claude model |

**Error handling.** If a request fails with `storage_bucket_required`, the engineer should check that the region's bucket is active and that EFS is turned on for the project.

**Decision.** Alerts on the key get the shorter response target, given the one-hour window.